**Q: What exactly is in the saved config that Claude Desktop leaves on a laptop between launches?**

For an Enterprise Admin Console deployment on Claude Desktop 2.7032.0 or later, the device keeps part of the last downloaded configuration and applies it at the next launch. That copy holds:

- your organization's ID and name
- the **Block essential telemetry** and **Block nonessential telemetry** switches
- the **Microsoft 365 native sign-in broker** and **Default Quick Entry shortcut** settings
- some restrictions, for example **Block nonessential services** turned on or **Allow local MCP servers** turned off

Starting with Claude Desktop 7.37095.0, **Block auto-updates** turned on is among those saved restrictions.